"Any 5xx, try again five times" is the policy in a meal-kit company's data loader. A reviewer asks whether the server offers any hint about when another attempt is welcome.

Claude Platform's Compliance API gives one in the `x-should-retry` response header. For a 500 Internal Server Error, whether to retry depends on that header, so the loader must check it first. The statuses 502, 503, 504 and 529 are transient and should be retried with exponential backoff, meaning progressively longer waits, except when `x-should-retry` is `false`.

Three kinds of response are exceptions to that general rule for 502, 503, 504 and 529: local sessions (those running on users' machines) being temporarily unavailable, a delete that was not run, and Security posture errors. The loader should recognize those cases separately instead of passing them through its generic backoff path.